Behind a TLS-inspecting proxy or a private certificate authority (CA), Claude Code may fail to verify the certificate it receives. Setting `NODE_TLS_REJECT_UNAUTHORIZED=0` is the wrong response, because certificates then go completely unvalidated. If the SSL certificate error names the variable for extra CA certificates, export the CA bundle that your organization uses and tell Claude Code where the file is by setting `NODE_EXTRA_CA_CERTS=/path/to/ca-bundle.pem`.